Gareth maintains two features for a shop: a quick stock lookup that should feel instant and a tricky reorder planner that chains several tools. He is hunting for a number that caps how many tokens Claude spends reasoning.

Current models have no thinking token budget. For extended thinking with tools on Claude Sonnet 5.5 in the Claude API, the control is the effort level in `output_config`. The default is `"high"`. Choosing `"low"` or `"medium"` trades depth for speed and cost, and `"xhigh"` and `"max"` are for the hardest problems. As Python SDK arguments for the stock lookup:

```python
thinking={"type": "adaptive", "display": "summarized"},
output_config={"effort": "low"},
```

The planner can stay at `"high"` or move to `"xhigh"` if it proves very hard. At lower effort, Claude Sonnet 5.5 may skip thinking entirely on easy requests. Thinking tokens count toward `max_tokens`, so Gareth should leave headroom there.